**Q: Experienced with tunnels, first time changing the certificate option in Claude Enterprise. How do I build the second MCP tunnel install, and at what point may I start dismantling the old one?**

Run the Helm setup or the Docker Compose setup from start to end, treating it as another install of an existing tunnel. Select the new certificate option, and on Helm use the `gateway.replicaCount` that you chose to keep all installs within three tunnel clients (pods and hosts).

The gate for the removal phase is the setup page's tool call test. Move added hosts and remove the first install only after the second install passes it. The exception is early removal, where specific CA conditions meant that the first install was already removed before this setup.